**New to Claude here. A teammate told me to skim the "system card" for Claude Fable 5.1. What is in it? Is it the same thing as the system prompt?**

No, they are two different documents with similar names. The system card for Claude Fable 5.1 covers safety evaluations and deployment decisions, and it does so for two models, Claude Fable 5.1 and Claude Mythos 5.1. Read it when you want to know how those models were evaluated for safety and what Anthropic decided about deploying them. It is on Anthropic's site at https://www.anthropic.com/claude-fable-5-1-mythos-5-1-system-card.

The system prompt is the set of instructions that Claude Fable 5.1 uses on claude.ai and the Claude apps, and Anthropic publishes that one separately in the Claude Platform release notes.